**`POST /v1/organizations/claude_tag/bundles`**

This Claude Tag API request (beta, Claude Enterprise plan) creates a bundle, a collection of what Claude needs that can be attached to a Slack channel. The body takes a `display_name`, and `description` and `instructions` for Claude are optional. A freshly created bundle is empty and applies nowhere.

```bash
curl -X POST \
  "https://api.anthropic.com/v1/organizations/claude_tag/bundles" \
  -H "content-type: application/json" \
  -H "x-api-key: $ANTHROPIC_API_KEY" \
  -H "anthropic-version: 2026-10-21" \
  -H "anthropic-beta: experimental-claude-tag-2026-10-21" \
  -d '{
    "display_name": "Support tools",
    "description": "Billing and status lookups for the support team"
  }'
```